**Walk me through what happens, in order, when I run /ai-governance-legal:policy-starter.**

The policy-starter skill, part of the ai-governance-legal plugin in Anthropic's claude-for-legal repository, gives Claude this sequence:

1. Read the practice profile, the CLAUDE.md file describing your team.
2. Run a scope interview about sections, audience and deployment context.
3. Web search for current published model policies and guidance.
4. Draft the sections you selected, with `[review]` flags on the choice points.
5. Output the draft package: header, sources block, reviewer note and adoption checklist.
6. Close with a next-steps decision tree.

Drafting comes fourth, after the profile, the interview and the research. An unpopulated profile halts the run at the first step.